**Connector calls jumped on November 9**

*My chart of Cowork connector calls from the Claude Enterprise Analytics API leaps on November 9, 2026. I was about to credit our training session. Is the growth real?*

It may be a counting change. Some Cowork sessions run in the cloud, in Anthropic-managed environments instead of on the user's machine. In user activity, `connectors_used_count` counts successful connector calls from those sessions, but leaves out most of them for dates before November 9, 2026. This holds in both `cowork_metrics` and `chat_cowork_unified_metrics.sessions`.

Earlier dates are not restated, so organizations running cloud sessions see a rise that day with no change in use. Don't compare totals across that date. The most recent available day can also read low until the next day's data arrives.